**What will I actually see on screen if I use the git-caching status line example in Claude Code?**

That depends on whether the cache file holds a branch name. If it does, the line has the form `[MODEL] 📁 DIR | 🌿 BRANCH +STAGED ~MODIFIED`, where the last two values count staged and modified files. Without a cached branch, you get just `[MODEL] 📁 DIR`.

The model comes from `model.display_name` in the JSON that Claude Code passes on stdin, and the directory is the base name of `workspace.current_dir`, not the full path. In Bash, with that JSON stored in `input` and the git values read from the cache:

```bash
MODEL=$(echo "$input" | jq -r '.model.display_name')
DIR=$(echo "$input" | jq -r '.workspace.current_dir')

if [ -n "$BRANCH" ]; then
    echo "[$MODEL] 📁 ${DIR##*/} | 🌿 $BRANCH +$STAGED ~$MODIFIED"
else
    echo "[$MODEL] 📁 ${DIR##*/}"
fi
```